Pyvar Regulatory is a plugin listed in the Claude marketplace at claude.com/marketplace/plugins/pyvar-regulatory. Its listing summarizes the plugin as "30 functions: Basel III/IV, FRTB, ICAAP/SREP, MiFID II, EMIR, Solvency II, CRR2", naming the seven regulatory areas that the functions address. The listing describes these as pyvar's regulatory-capital functions, and the page carries an "Add to Claude" button for the plugin.